Gradial's execution harness is the larger system the marketing startup built around Claude. Anthropic's case study lists four parts that it includes. An orchestration engine decomposes marketing jobs into subtasks and routes them to the best model. A knowledge graph stores each customer's brand and workflow context. Integration connectors and skills cover enterprise marketing systems. Governance layers check every output.